**What does "fixed output" mean as a reason for being non-promptable? A concrete case would help.**

Claude Platform gives two typical offerings that are non-promptable because of fixed output. The first is product descriptions: the end customer browses a catalog and sees descriptions written from the developer's product data. The second is expense categorization: the end customer submits a transaction and gets back a category from the developer's list. A shopper looking at a lamp sees text based on the store's data about that lamp, and an employee submitting a taxi receipt gets one of the listed categories. A product that gives customers more control than these typical versions should be classified by what they can actually do.